OpenSEO, the search engine optimization (SEO) plugin in the Claude marketplace, describes its audience in two parts. Its listing says the plugin is "approachable for entrepreneurs doing SEO for the first time," and adds that it is powerful enough to grow with users as they learn. Both halves of that description are the listing's own claims about the plugin.